Regulators have updated their guidance, and a quality manager at a device maker wonders which of his existing documents now fall short. He also wants the numbers in those documents to match what sits in the company's own systems. Bluenote, which builds life sciences agents on Claude, addresses both needs, according to Anthropic's case study on the company. Its agents identify gaps in existing documentation by checking it against the latest regulatory guidelines, and they propose opportunities for increased compliance and quality. For the data question, the agents securely retrieve information from clients' data warehouses and quality management systems. Pulling from those systems is meant to give end-to-end data traceability and consistency.